Priya runs operations at a mid-sized logistics firm, and her analysts keep asking which online data courses they should take. She already works with Claude every day and wonders whether it can connect to the learning platform her company uses.

The Claude marketplace has a plugin for this, called DataCamp, at claude.com/marketplace/plugins/datacamp. Its listing describes it as "DataCamp catalog and team admin for your AI assistant." That one line names both halves of what it covers. The catalog half concerns DataCamp's courses, tutorials, projects, and exercises. The team admin half concerns managing groups, members, and assignments, and it requires authentication. Priya can open the listing page and use its "Add to Claude" button, which opens in a new tab.